After saving her login to a garden-supply site, a landscaper named Odile asked Claude to reorder mulch. A card appeared asking her to let Claude sign in with the saved login. She had expected no interruption and wondered whether she had set something up wrong.

Nothing was wrong. The card reflects the default behavior of saved logins for Claude's browser tasks, the beta feature Anthropic announced on Dec 18, 2026, which lets Claude's cloud browser sign in to a site with a stored login. By default, saved passwords are locked with the user's passkey, and the user approves each sign-in. Odile no longer types the password, since the browser enters it, but every sign-in waits for her approval.

The default stays in effect unless she sets that login to Always allow, under which Anthropic holds the encryption key and can open the password.